When sending a batch of Message creation requests to Claude, a developer can add four optional headers alongside the body. Three of them carry a plain string: `anthropic-version`, `anthropic-user-profile-id` and `anthropic-workspace-id`. The remaining one, `anthropic-beta`, takes an array of `AnthropicBeta` values. This set of headers belongs to the beta version of Create a Message Batch, the Message Batches API call made with `POST /v1/messages/batches`.